A small agency runs a Rust service in which a Claude agent maintains client websites. The owner wants the agent's tool calls to be able to stop and wait for a sign-off, and the developer would like to set that up in one place for the toolset.

Managed Agents (beta) handles this with a permission policy on the agent toolset, the bundle of tools attached to an agent. Under the `auto` policy, a tool call can pause for approval. In the Anthropic Rust SDK, `auto` becomes the toolset's default through `.default_config(...)`:

```rust
use anthropic::types::beta::agents::{
    BetaManagedAgentsAgentToolset20260401Params,
    BetaManagedAgentsAgentToolsetDefaultConfigParams,
    BetaManagedAgentsPermissionPolicy,
};

let toolset = BetaManagedAgentsAgentToolset20260401Params::new()
    .default_config(
        BetaManagedAgentsAgentToolsetDefaultConfigParams::new()
            .permission_policy(BetaManagedAgentsPermissionPolicy::auto()),
    );
```

The developer then attaches the toolset with `.add_tool(toolset)` on `AgentCreateParams`. The service also needs an event-streaming loop that answers the calls that pause.